**Q: What exactly is in a Claude Desktop usage report?**

With usage analytics on (it's off by default) in a Claude Desktop third-party (Desktop 3P) deployment, each report contains only:

- A session count, one per conversation in the Claude or Code tab
- Input, output, cache read, and cache write token counts per conversation and model
- An estimated cost in US dollars per conversation and model
- The tab, such as `cowork`
- The model identifier, such as `claude-sonnet-5`
- The date and time of the activity
- A random conversation identifier
- A random app installation identifier, which crash reports and product analytics also carry
- The app version, operating system type and version, processor architecture, and the fixed product label `claude-desktop`

Anthropic ties each report to the user's Claude account.